A trainer named Beatriz is preparing an onboarding session for new support hires who will use Claude for drafting. She wants to teach them the same standards the drafts are supposed to follow.

The /draft-response skill in Anthropic's customer-support plugin (anthropics/knowledge-work-plugins) lists seven core principles of customer communication. The first is to lead with empathy. The second is to be direct, with the bottom line up front, because customers are busy. The third is to be honest. The fourth is to be specific, using concrete details, timelines and names. The fifth is to own it, taking responsibility when appropriate. The sixth is to close the loop with a clear next step or call to action. The seventh is to match the customer's energy. Beatriz can use these seven as the outline for her session.